**Code review claims in the Powered by Claude directory**

Over 67,000 repositories and a 20% average gain in engineering velocity are the figures given by Ellipsis, an AI software developer in claude.com's Powered by Claude directory that reviews code, fixes bugs, tracks productivity and automates workflows. Halving both review time and bugs through context-aware automated reviews is the claim made for CodeRabbit. For developers trying to understand a large codebase with intelligent code search and analysis, the directory's code review and repository analysis tool is Greptile. The numbers come from the vendors' own listings.